A print-on-demand service sends Claude-written hiking guidebooks straight to the typesetter. The TypeScript backend uses `betaAutoResumeMiddleware()`, so the team assumed every manuscript would be complete, until a proof arrived with its last chapter ending mid-paragraph.

That middleware automates Resumable Messages, the beta Claude API feature that continues a paused turn with a resumption token, for requests through `client.beta.messages`. Automatic resuming doesn't guarantee a finished result. The final response can still be incomplete in two cases: the turn used up the limit on resuming requests set when the client was created, or a response stopped without getting a token.

The service should inspect the last response before typesetting. A `stop_reason` of `end_turn` means the turn finished, and `stop_details` holds the resumption information for a paused one. Raising the limit permits more requests, each of which the API bills.